After weeks of trial runs, a developer tuning an autonomous crossword-clue generator wonders whether the records of those hundreds of throwaway experiments clear out by themselves. With Claude Managed Agents (beta), they do not. Each run is a session, a running agent instance within an environment, and sessions are stateful resources. Their transcripts persist until you delete them, so tidying up the old experiments is a step he has to take himself. The same retention terms cover zero data retention (ZDR): Managed Agents is not eligible for ZDR. There is a single exception, which is self-hosted Managed Agents under Legacy ZDR. His sessions run in the Anthropic-managed cloud sandbox, so that exception does not apply to the crossword project.